A report with charts and photographs can be sent to Claude as a PDF, but only the words extracted from it can be referenced as evidence, since images can't be cited. PDF is one accepted input for cited answers. The other two are plain text and custom content, where you provide your own content blocks. These formats and the text-only limit define the inputs of the Claude API's citations feature on all active Claude models.